**Notes for skill authors and repository maintainers**

A skill is a set of instructions for an agent, and its `SKILL.md` file carries a `name` and a `description`. If you maintain a repository that sessions on a self-hosted Claude Managed Agents server use, three server behaviors affect you.

**Commits to `.claude/skills` are instructions.** An agent can follow the skills in the `.claude/skills` directory of its session's repositories. Anyone with commit access to that directory can therefore instruct the agent. By default, the server tells the agent to look there, because `git.repository_skills` (`CMA_GIT__REPOSITORY_SKILLS`) is `true`. Your operator can set it to `false`, but that only removes the pointer. An agent that lists the repository's files can still come across a skill and follow it, so the question of who can commit there matters under either value.

**Names and descriptions have length limits.**

| `SKILL.md` field | Setting | Environment variable | Default |
| --- | --- | --- | --- |
| `name` | `skills.max_name_chars` | `CMA_SKILLS__MAX_NAME_CHARS` | `64` |
| `description` | `skills.max_description_chars` | `CMA_SKILLS__MAX_DESCRIPTION_CHARS` | `1024` |

A 70-character name is too long for a server with default settings. The operator can raise the name limit, up to a maximum of `255`.

**Agent commits have a configurable author.** When you read the history of your repository, an agent's commits show the author `Claude` with the address `noreply@anthropic.com`, unless the operator replaced them. The replacement takes two settings, `git.commit_author_name` and `git.commit_author_email`, which must be set as a pair.

An operator who agrees to longer names and a house identity writes this in the server's YAML settings file:

```yaml
skills:
  max_name_chars: 100
git:
  commit_author_name: Platform Agent
  commit_author_email: platform-agent@example.com
```